**Do I resend tool results after a thread compacts?**

*Q: So here's my worry. I sent `tool_result` blocks on a Claude message thread, and that very request hit the compaction trigger. The API didn't store it. Do I need to send those results again in the new thread?*

You don't. With threshold compaction on a message thread (beta headers `message-threads-2026-08-12` and `compact-2026-01-12`), the summary covers the whole conversation. That includes the new messages in the request that reached the trigger, your `tool_result` blocks among them.

Provided the `compaction` block's `content` isn't `null`, start the new thread with an `assistant` message containing only that block. A `null` value means that no summary exists. Thread compaction is available on the Claude API, Claude Platform on AWS, and Claude in Microsoft Foundry.